**Questions and answers: `MemberListResponse` and List Compliance Group Members**

*What does `MemberListResponse` stand for in the Claude Compliance API?*

It represents a group member. Anthropic's API reference describes the object in one line, "Group member for compliance responses." The word "List" appears in the object's name, but the description speaks of a group member, not of a group.

*Which endpoint does the object belong to?*

`MemberListResponse` belongs to List Compliance Group Members, the Claude Compliance API operation that lists who is in a given group.

*How is that endpoint called?*

A client sends an HTTP GET request to the following path:

```
/v1/compliance/groups/{group_id}/members
```

*Where does the caller say which group it wants?*

The group is named in the URL path itself. The placeholder `{group_id}` sits between the `groups` segment and the `members` segment, and the caller replaces it with the identifier of the group whose members should be listed.

*How would a client list the members of two different groups?*

Since the path holds a single `group_id`, the client would call `GET /v1/compliance/groups/{group_id}/members` for the first group and call it again with the second group's identifier in place of the first. The method and the fixed parts of the path are identical in both requests.

*Where is the endpoint documented?*

Both the path and the `MemberListResponse` object appear on the "Members" page of the Claude platform's API documentation: https://platform.claude.com/docs/en/api/compliance/groups/members.